**Three tool-related `API Error: 400` messages in Claude Code**

`API Error: 400 due to tool use concurrency issues`, `API Error: 400 orphaned tool_result in conversation history` and `API Error: 400 duplicate tool_use ID in conversation history` are request errors in Claude Code. Each carries the status code 400 and concerns tool use. The first cites concurrency, the second an orphaned `tool_result`, and the third a repeated `tool_use` ID. They belong with request errors rather than server or network errors, and they apply in the CLI, the Desktop app and cloud sessions.